Searching replies for phrases like "I can't help" is how a self-defense coaching app spots declined questions today. The check is fragile, and the developer also doesn't know at what moment in a Claude API call the code should run it.

Claude Platform treats a declined request as a refusal with its own fields. Anthropic's "Refusal responses" reference describes two things that this developer needs: the fields of a refusal, and when a refusal arrives. The fields tell the app what to read in place of matching text. The timing tells it where in the request flow the check belongs.

That reference also covers how a refusal shows in batches, threads, compaction and Managed Agents. Once detection rests on the documented fields, the app can send the request to a second model, following Anthropic's example "Retrying a refused request on another model". Empty responses and repeated refusals are addressed in "Refusals and fallback troubleshooting".